Marta handles procurement at a logistics firm. Her engineers call the Anthropic API, her analysts use Claude for Work, and one contractor runs Claude Code from his own Claude Pro subscription. She wants to know whether a single set of Anthropic retention rules describes all three cases.

It does not. Anthropic's commercial data retention policy applies to commercial products such as Claude for Work and the Anthropic API, so it answers her question for the engineers and the analysts. Consumer products, meaning Claude Free, Pro and Max, are handled in a separate Anthropic Privacy Center article, and Claude Code used from an account on one of those plans falls under that consumer article too. For the contractor's Pro account, Marta needs the consumer article, even though he is coding for a business.